Adding `REPL` to the `disabledBuiltinTools` setting is how an organization keeps one experimental feature off in the third-party (3P) Claude Desktop installs that it manages. The feature depends on `coworkEgressAllowedHosts` being `*`, on folders and built-in tools being unrestricted, and on a person enabling it in `settings.json`. It shipped in v19.9903.0 on 2026-12-10 and is called Code Mode.